While automating setup for a real-estate listing writer, a developer registers a new Amazon S3 bucket with Anthropic and immediately tries to link it to a workspace. The Admin API answers `storage_not_attachable`.

In customer-owned storage for Enterprise Frontier Safeguards (EFS, in beta), an External Storage is Anthropic's record of your bucket. This attach error has two usual causes: the bucket isn't activated, or `external_storage_id` doesn't name External Storage in your organization. Here the activation step was skipped. In the Python SDK:

```python
client = anthropic.Anthropic()

storage = client.beta.organization.external_storage.activate(
    "estrg_01SDCCSbTxrXDpWc1phhtcfK"
)

print(f"status: {storage.status.type}")
```

Anthropic checks the bucket, its KMS key, and the roles while the request runs. A status of `available` means the bucket is ready to attach. If the ID was wrong, correct it. Then send the attach request again. When the `message` gives some other reason, contact your Anthropic account team.